A budget analyst notices that Claude handles his spreadsheet with a method he never taught it, and a colleague mentions a report workflow that arrived from the IT team. He wonders where these abilities in Claude Desktop for Claude for Government originate.

They are skills, which are instruction sets Claude loads when a task matches them, and in Claude for Government they have three origins. Some are created or uploaded by the user. Others are bundled in plugins that administrators deliver, and they arrive along with the plugin. The third group ships with Claude Desktop for common document tasks, such as working with spreadsheets and presentations, and Claude loads those automatically when a task calls for them. His spreadsheet help fits the third group, and the IT team's workflow fits the second.